The per-organization cap on Claude Managed Agents scheduled deployments (beta) is 1,000. A scheduled deployment is the resource that lets an agent start sessions by itself on a cron schedule, and the limit applies to how many of them each organization can have. An organization whose needs exceed that number should get in touch with Anthropic support.